A printout of the scoring table with a sentence bolted on top does not count as a finished trade study memo. What counts is a document that an engineer would be willing to put their name on: one that makes a recommendation, backs it with evidence and the finding on how sensitive the result is to weighting, explains which options fell out and why, and admits what remains open. The trade-study-report skill in the Claude for Manufacturing plugin holds its decision memo to this bar.